# Four example offerings on Claude Platform, sorted by what they limit

An offering, here, is a way your product lets your own customers, called end customers, use Claude. Instructions travel to Claude and output comes back, and Claude Platform sorts each offering into one of two classes by whether those two flows are open. When both are open-ended, the offering is promptable. When the product reliably limits one flow or both, it is non-promptable.

| Offering | Instructions to Claude | Output from Claude | Class |
|---|---|---|---|
| Coding assistant | People ask for anything | The code Claude writes | Promptable |
| Meeting recap | You write them | A summary | Non-promptable |
| Shopping assistant | People use their own words | Only your listings | Non-promptable |
| Fraud check | People only make a purchase | "approved" or "declined" | Non-promptable |

Each of the three non-promptable rows gets there by a different route: the recap closes the instructions, the shopping assistant closes the output, and the fraud check closes both. In every case the limit counts only when the product enforces it with guardrails. A limit that is intended but unenforced does not earn the non-promptable class.

The class matters because promptable and non-promptable offerings each come with their own requirements, and those requirements contain the rules for serving end customers with Enterprise Frontier Safeguards (EFS). With EFS on Claude Platform, the coding assistant can serve only end customers who are eligible for EFS. The fraud check can serve all of its end customers, and eligibility is needed only for those who store their own safety data and review their own Safety Cases. For EFS on a cloud platform, including Claude Platform on AWS, begin with the requirements for each kind of offering. The class also sets how many user profiles you need.